A cooking-class assistant runs on Claude Opus 4.8 through Claude in Amazon Bedrock. When the instructor moves from knife skills to sauces, the app pastes new rules into the student's next message, which makes the app's instructions look like the student's words.

Mid-conversation system messages, system instructions placed partway through a conversation, fit this case. A July 15, 2026 entry listed them as available for Claude Fable 5, Claude Mythos 5, and Claude Opus 4.8 on three platforms: the Claude API, Claude in Amazon Bedrock, and Claude Models on Google Cloud (Google managed). No beta header was required.

That entry corrected earlier availability notes, so a developer who planned from an older note should rely on the July 15 list over it. The app's model and platform both appear there, and the sauce rules can travel as a system message.